A lender's relationship officer wants to know at a glance whether a borrower can pay its interest and meet near-term bills, and needs cutoffs for coloring those ratios.

The 3-statement-model skill in Anthropic's anthropics/financial-services repository gives color thresholds for three coverage and liquidity metrics, and in each the higher values are green. Interest Coverage is green above 4.0x, yellow from 2.5x to 4.0x and red below 2.5x. Current Ratio is green above 1.5x, yellow from 1.0x to 1.5x and red below 1.0x. Quick Ratio is green above 1.0x, yellow from 0.75x to 1.0x and red below 0.75x.

Applying these bands, the officer colors an Interest Coverage of 3.0x yellow, a Current Ratio of 1.8x green and a Quick Ratio of 0.6x red.